**Q: Found `drop_block` for Claude Opus 5.6 and our 400s vanished. Can we leave it on permanently and skip fixing our history edits?**

Treat it as a stopgap. Setting `prefix_mismatch_behavior: "drop_block"` in `thinking.block_binding`, with the beta header `anthropic-beta: thinking-binding-controls-2026-08-01`, lets a Messages API request succeed when it fails the prefix check. That check verifies that the `system` prompt, `tools`, and messages before a returned `thinking` block haven't changed.

Success has a cost. The request proceeds without the reasoning in the dropped blocks, and dropping blocks can raise output tokens. Use the setting for running conversations where an edit can't be avoided, and replace the edits in your code with append-only patterns, such as appending a `role: "system"` message on a supported platform.